Fetching active alerts in the example Rust Model Context Protocol (MCP) weather server starts with `get_alerts` converting the state code to uppercase and building a National Weather Service API URL:

```rust
const NWS_API_BASE: &str = "https://api.weather.gov";

let state = state.to_uppercase();
let url = format!("{NWS_API_BASE}/alerts/active/area/{state}");
```

That URL is requested with a `reqwest` GET carrying a User-Agent header and `Accept: application/geo+json`. The response passes through `error_for_status()` before its JSON body is deserialized into the type the caller asks for. One generic function does this work, `make_nws_request<T: DeserializeOwned>(url: &str)`, called here as `make_nws_request::<AlertsResponse>(&url)`.